A VPN (virtual private network) is one of the potential causes of a Claude API connection error, alongside firewalls and network restrictions. The troubleshooting step for it is simple: ensure that you are not using a VPN at the moment you run the request. If the error persists with the VPN off, firewall rules and network settings that might block the Claude API endpoint are also worth checking.